`client.beta.organization.spend_limits.effective.list` is the Python SDK method, under the `beta` namespace, that lists Claude Enterprise members' effective spend limits through the Spend Limits API. Iterating the result fetches further pages automatically, so `limit=20` sets the page size. For each row whose scope type is `user`, this code prints the user ID, the period-to-date spend and the amount, substituting "unlimited" when the amount is null:

```python
client = anthropic.Anthropic()

effective_limits = client.beta.organization.spend_limits.effective.list(limit=20)

for effective_limit in effective_limits:
    scope = effective_limit.scope
    if scope.type == "user":
        amount = effective_limit.amount or "unlimited"
        print(f"{scope.user_id}: {effective_limit.period_to_date_spend} of {amount}")
```